The homepage of a Sign in with Claude OAuth app (beta) must be on a proven domain before you can send a change to the app for review. A domain becomes proven when you add the DNS TXT record that the Claude Console gives you and the check succeeds. One exception exists: a change that does nothing except remove the homepage or the logo needs no proven homepage. Removing the homepage's hostname still restricts a live app's sign-in to test users.